Someone trying to identify where tool names such as `ploy_start`, `ploy_stop` or `ploy_send` come from in Claude will find them in a marketing plugin's tool list. That list also contains `ploy_answer`, `ploy_questions`, `ploy_read`, `ploy_mark_read`, `ploy_get`, `ploy_list`, `ploy_update`, `ploy_delete`, `ploy_recover` and `ploy_upload`, among others. All thirteen belong to the plugin for Ploy, an AI marketing platform listed in the Claude marketplace.